The `eval-generation` skill in Atlan's Analytics Agent plugin writes an eval set for testing the user's agent. The set consists of 20 questions the team already asks, each with a known answer. It can be kept locally or saved to Atlan Trident. The skill is used when someone asks to build evals.